`sendCommand` is the command channel send method in the Zoom Video SDK's native Linux and Windows SDKs, according to the Zoom plugin in Anthropic's knowledge-work-plugins repository. A null first argument broadcasts, and a user as the first argument targets that participant:

```cpp
sendCommand(nullptr, msg)  // Linux broadcast
sendCommand(NULL, msg)     // Windows broadcast
sendCommand(user, msg)     // targeted, both platforms
```

Incoming commands on these platforms arrive through the `onCommandReceived` callback, not the `command-channel-message` event that the Web SDK uses.